**`chatSessionRetentionDays` and Claude for Government**

`chatSessionRetentionDays` is one of the session retention keys used in other Claude Desktop deployments. None of these keys applies to Claude for Government, so administrators should leave them out of the configuration profile. The Config page in Claude for Government has no setting for automatic deletion of idle conversations either. Cleanup is left to users, who can delete inactive chats and Cowork tasks in bulk. Cowork is the Claude Desktop mode for longer tasks with a local workspace folder.